**Recovering an interrupted eval round**

Suppose an eval of a Claude-powered app is cut off at its time limit during `/claude-api hillclimb`, or it exits and `vN/results.jsonl` in the round's directory is short of rows. The remedy in both cases is to re-launch the identical runner command, which picks up at the point where work ended. That is safe because of the runner's idempotent resume, which operates on each (case, rep) pair, meaning one eval case and one repetition of it.